More than 10,000 citation styles, defined in CSL (Citation Style Language), are available when a reference has to be written out in a particular form. Among them are APA, MLA, Chicago, Harvard, IEEE, AMA and Vancouver, together with the Nature, BMJ and Lancet styles. The Claude marketplace plugin that formats citations across this range of 10,000+ styles is Scholar Sidekick, through its `formatCitation` tool.